**Q: Several Claude Code mods hook the same event as mine. Can any mod just jump past the others?**

Not any mod. Mods are plugins that hook Claude Code events, and the call for skipping other mods' hooks is `next.to`. Your mod may call it only when it runs in the `prepend` or `append` tier.

Who can place a mod in those tiers depends on the scope of the `prependPlugins` or `appendPlugins` setting, so check that scope first.

To learn which tiers each one can skip to, open the mods type declarations, search for `type Next<`, and read its `to` entry. The copy that Claude Code writes into your mod's directory matches your version, while the GitHub copy can describe a newer or older one.